**Q: So we agree the agent's quality bar up front, we can still adjust it after early experiments, and then it gets frozen at some point. Have I got that right?**

Yes, that is the sequence Anthropic's forward deployed engineering (FDE) team recommends. Agree the acceptance criteria in writing, with the teams who will sign off, before the build starts. Treat specific quality targets as a starting point and adjust them after real experiments with real data, since it is often hard to know what is achievable earlier. Then lock the targets before production testing, because a bar that keeps moving is a common reason go-live is delayed. The agreed bar is a gate for go-live, not a ceiling: the team can continue improving the agent once it is live.